Paused tool calls in Claude Managed Agents, those whose evaluated permission is `ask`, are still pending after a client reconnects. Go code answers them exactly as the regular stream loop does, by sending an allow or deny confirmation. This also covers an `ask` in the listed history with neither a confirmation nor a result. Below, `call` is the paused event and `result` is the decision.

```go
_, err := client.Beta.Sessions.Events.Send(ctx, session.ID, anthropic.BetaSessionEventSendParams{
    Events: []anthropic.BetaManagedAgentsEventParamsUnion{{
        OfUserToolConfirmation: &anthropic.BetaManagedAgentsUserToolConfirmationEventParams{
            ToolUseID: call.ID,
            Result:    result,
        },
    }},
})
```